**Refusal logging that assumes one shape**

Amara's Rails app writes a log line whenever Claude declines a request. The app uses the beta types of the Anthropic Ruby SDK and reads a refusal's fields straight from `stop_details`. She is upgrading to version 2.25.0 and wants to know whether that logger is still safe.

It needs a type check. In 2.25.0 (2026-12-22), `stop_details` became a union in the beta types, meaning that the value can be one of several types rather than always a refusal. The same release added `schema_enforcement_failed` to the beta `stop_details` types, so that is one case her code can meet.

Amara changes the logger to check the type of `stop_details` first and to read the refusal's fields only when the value is a refusal. The change to a union was made in the beta types.